**I assumed that connecting our wiki to Anthropic's Customer Support plugin would also cover bug reports, since our internal docs live there. Is the wiki enough?**

Bug reports come from a different connection. In the Customer Support plugin from Anthropic's knowledge-work-plugins repository, your wiki is added as the knowledge base, which provides internal documentation and existing KB (knowledge base) articles. For bug reports and feature requests, you add your issue tracker as the project tracker. A team that wants the plugin to draw on both kinds of material should connect both sources, and each one is added through Claude settings.